**Download failed between listing and fetching**

*My job lists a project's attachments in the morning and downloads them hours later. A few downloads now return 404, only for projects with `is_coordinated` set to `true`. Are people deleting files mid-day?*

They may simply be saving them. In the new projects experience, which is what `is_coordinated: true` indicates, each save assigns the file a new ID, and the Compliance API answers 404 for the previous one. The file can still be in the project. Handle the 404 by calling List project attachments again for that project, which returns the current ID, and download with that. This applies to Claude Enterprise organizations and uses the same `read:compliance_user_data` scope on the Compliance Access Key as the first listing.